**Explicit markers where automatic caching is unsupported**

Explicit `cache_control` markers, attached to individual content blocks, are the only way to set prompt cache breakpoints for Claude on a model or platform that lacks automatic caching. Automatic caching is requested with a top-level `cache_control` field, and where the feature is missing that field is rejected. Check availability for the target model and platform before sending it.

```json
"system": [
  {"type": "text", "text": "<large shared prompt>", "cache_control": {"type": "ephemeral"}}
]
```